**Annotated commit: drop single-member enums for Claude Go SDK v2**

```text
Move Managed Agents (beta) code to Go SDK v2 constants
```

*Why this commit exists.* Go SDK v2 is the first to use Claude API version `2026-10-21`, and it removes the enum types of required fields that allow one value. Almost all were the `Type` field of structs under `client.Beta`, covering Agents, Deployments, Deployment Runs, Dreams, Environments, Memory Stores, Sessions, User Profiles, and Vaults. Those fields now take a type from the `shared/constant` package, the approach `TextBlockParam.Type` already followed. In C# SDK v13 the counterpart is a `JsonElement` filled by the constructor.

*Hunk 1: requests.* The `Type` line is deleted, because the omitted field marshals as its one value.

```go
// Before
anthropic.BetaManagedAgentsTextBlockParam{
	Type: anthropic.BetaManagedAgentsTextBlockTypeText,
	Text: "Hello Claude!",
}

// After
anthropic.BetaManagedAgentsTextBlockParam{
	Text: "Hello Claude!",
}
```

*Hunk 2: structs with nothing else inside.* The always-allow policy had `Type` as its sole field. Such structs gain a constructor, here `NewBetaManagedAgentsAlwaysAllowPolicyParam()`. Our code sets it as a union member, where a pointer to the empty struct is also valid:

```go
OfAlwaysAllow: &anthropic.BetaManagedAgentsAlwaysAllowPolicyParam{}
```

*Hunk 3: responses.* Reading code compares against the string itself.

```go
// Before
switch event.Type {
case string(anthropic.BetaManagedAgentsAgentMessageEventTypeAgentMessage):
}

// After
switch event.Type {
case "agent.message":
}
```

*Note for the C# client repository.* The matching edit there is `message.Type.GetString() == "agent.message"` in place of the comparison with `BetaManagedAgentsAgentMessageEventType.AgentMessage`. C# code that separates union variants with `TryPick*`, `Switch`, or `Match` needs no edit.